**Q: I'm fine with my Bedrock agent having a shell, but I'd like a say in whether its commands run automatically. Is there a Terraform setting for that, and does it exist for other tools too?**

Use `permission_policy`. In the `anthropic_beta_bedrock_agent` resource of the Anthropic Terraform provider (`anthropics/anthropic`, public beta), per-tool overrides go in `tools.agent_toolset_20260401.configs`. The `bash`, `edit` and `glob` blocks there each have an optional `permission_policy`, which controls whether that tool's calls are auto-approved or require confirmation. Because it sits inside each tool's block, tools can have different policies:

```terraform
tools = [{
  agent_toolset_20260401 = {
    configs = [
      { bash = { permission_policy = { always_ask = {} } } },
      { glob = { permission_policy = { always_allow = {} } } }
    ]
  }
}]
```